Foundation, pilot, scale: these are the three stages through which Anthropic suggests a financial services firm can adopt Claude. Each stage comes with the actions and pro-tips that, in Anthropic's account, work at that point in a rollout. Together they form the three-phase adoption playbook in Anthropic's deployment guide for financial services, introduced on May 5, 2026.